# FAQ: what a self-hosted Agent Proxy contacts at Anthropic

These answers cover the self-hosted Agent Proxy, a public beta proxy that you run in your network for Claude Tag sessions in a self-hosted environment.

**Does the proxy send telemetry?**
The running proxy sends none. It does send a heartbeat to the Anthropic API roughly every 30 seconds, carrying details such as a random ID and the proxy's version.

**What else does it request for itself?**
It uses its Agent Proxy key to get short-lived tokens, obtains Anthropic API tokens for runners and sessions, and fetches the certificate authority (CA) certificate for the GitHub relay. All of these are Anthropic API calls, and the running proxy calls no other Anthropic address for itself.

**What is the GitHub relay?**
It applies when a session uses Anthropic-managed git. The proxy decrypts the session's requests to github.com and to GitHub's API, upload, and archive hosts and passes each one whole to Anthropic, which makes it as the session's GitHub identity. The relay can cover a GitHub Enterprise host your organization registered with Claude, even in a session whose repositories are all on github.com. Non-git tools that trust the proxy's interception CA are relayed too.

**Where does the proxy binary come from?**
On a VM and in Kubernetes, the proxy's own Claude Code downloads it from the Anthropic API.

**Why would `downloads.claude.ai` appear in outbound traffic?**
There are two reasons, both separate from the running proxy's own calls. On a VM, the proxy's Claude Code is installed and updated from `claude.ai` and `downloads.claude.ai`. The proxy's `doctor` command also checks that it can reach `downloads.claude.ai`.